Subtitle jobs at a video localization shop keep bumping into the company's Claude API ceiling during release weeks. The developer's plan is to carve out a fresh area of the account for that pipeline and type in a bigger number there.

That plan won't add capacity. On Claude Platform such an area is a workspace, a subdivision of an organization that separates projects, environments, or teams. A workspace's spend limits and rate limits work in one direction only: they can hold it below the organization's limits, and they can never raise those limits. A workspace where nothing has been set simply has limits that match the organization's.

So a new subtitle workspace with no custom limits already has the highest limits a workspace can get. The useful move is setting lower limits on the shop's other workspaces, so that they take less of the shared capacity.